A furniture retailer routes Claude API calls through a proxy that looks for the key in a header called `X-Api-Key`. Calls from the `ant` CLI are refused by the proxy even though the developer's key is set.

The mismatch is in the header name: `ant` puts the API key in `Authorization`. Two changes move it. First, he adds the key as a line in `ANTHROPIC_CUSTOM_HEADERS`, the environment variable for extra request headers, which requires the latest version of `ant`. Second, he unsets `ANTHROPIC_API_KEY` and `ANTHROPIC_AUTH_TOKEN`, which stops the CLI from sending `Authorization` as well.

```bash
unset ANTHROPIC_API_KEY ANTHROPIC_AUTH_TOKEN
ANTHROPIC_CUSTOM_HEADERS="X-Api-Key: <key>" ant models list
```

He avoids `--profile` for this call, since it makes requests ignore an `X-Api-Key` line in that variable unless a key or token is piped to the command.